Each `estimated_tokens` value is an increment. In a Claude API stream with the `thinking-token-count-2026-05-13` beta header, the field on a `thinking_delta` event gives the approximate count of reasoning tokens since the previous estimate, and it's `null` when the event has no estimate. This Python code accumulates the values from one parsed `thinking_delta` event at a time:

```python
estimate = event["delta"].get("estimated_tokens")
if estimate is not None:
    total += estimate
```

The resulting sum is approximate. Billed tokens come from the response's `usage` field.